**Q: One of our deployments lacks the short-lived system messages that the reminder trick depends on. Are users there stuck waiting with no word from Claude?**

**A:** They aren't. Put the request in the system prompt: ask Claude to give regular updates while it works. That is the option for long agent turns wherever turn-scoped system messages aren't available. For comparison, a turn-scoped system message is a `system` entry in `messages` with `"clear_at": "next_user_message"`, a Claude API beta named `mid-conversation-system-clear-at-2026-08-21`. Its instruction lasts until the next user message, so an application can count silent tool-calling steps and send a reminder only after several of them. Use that targeted reminder where the beta is available, and rely on the system prompt request where it isn't.